**Adding Zoom's browser video SDK to a bundled project**

To bring custom Zoom video into a web project built with a bundler, install from NPM and import the package. According to the partner-built Zoom plugin for Claude, NPM is the recommended route for the Zoom Video SDK for Web, with the CDN treated as a fallback strategy. The command and the import both use the package name `@zoom/videosdk`.

```bash
npm install @zoom/videosdk
```

```javascript
import ZoomVideo from '@zoom/videosdk';

const client = ZoomVideo.createClient();
```